**How can I see who accesses our EFS bucket and key, and what if it's someone unexpected?**

*We connected an Amazon S3 bucket and our own encryption key to Enterprise Frontier Safeguards on Claude Platform. Where do I audit who touches them?*

Check your own logs. For an Amazon S3 bucket used with Enterprise Frontier Safeguards (EFS, in beta), open **Event history** in AWS CloudTrail in `us-east-2` and look at the `AssumeRole` calls into the IAM roles that your setup created. For a customer-managed key, read the key's audit log.

Compare the callers with the expected Anthropic identities: the AWS account named in your bucket's setup file, and the identity named on the setup page for your key's service. If you find another caller, contact your Anthropic account team.